**Routines that propose skill updates in Claude Tag**

A routine in Claude Tag can sweep a channel's corrections into proposed skill updates on a schedule. Since Claude doesn't open skill pull requests unprompted, the routine acts as a recurring request. A weekly version looks like this:

```text
@Claude every Friday, review what you got wrong in this channel this week and open one PR to the skills repo with the fixes.
```

The pull request goes to the organization's skills repository, where a person reviews and merges it.